# Side bar or tab: choosing a place for Claude Code in VS Code

The Claude Code extension for VS Code lets you choose where its chat panel opens with two Command Palette commands. Whichever one you run, Claude Code then opens in that place by default.

**If you want the chat visible while you work,** run **Claude Code: Open in Side Bar**.

**If you want a new conversation as a tab beside your files,** run **Claude Code: Open in New Tab**.

Choosing the tab raises two further questions.

*Should files open in the same editor group as the conversation?* When a conversation's tab opens in a new editor group, the extension locks that group, and files you open go to a different group. To stop the extension from locking new groups, turn off `lockEditorGroups`. You can reach the extension's settings by pressing `Cmd+,` (Mac) or `Ctrl+,` (Windows/Linux) and searching for "Claude Code". The change does not release existing locks: a group that is already locked stays that way until you unlock it.

*How do you get back to earlier work?* From a conversation's editor tab, the **Session history** button opens past conversations. The details depend on **New Look**, the extension setting that changes the design of the chat panel and sessions list. With New Look off, the button may be missing, and the sessions list serves instead. To add a session to a group, right-click the session and choose **Move to Group...** with New Look on, or **Add to group** or **New group from session** with it off.